Catching "rm -rf" however many spaces separate the words takes `rm\s+-rf`, and `chmod\s+777` does the same for "chmod 777", since both accept one or more spaces. To detect either "eval(" or "exec(", a single alternation works: `(eval|exec)\(`. The call "console.log(" is matched by `console\.log\(`, with the dot and parenthesis escaped. An assignment written as "API_KEY=" or as "API_KEY =" is caught by `API_KEY\s*=`. All five are sample rule patterns from writing-hookify-rules, the skill that teaches rule syntax for the hookify plugin in anthropics/claude-plugins-official.